A batch of 1,200 uploaded documents will not fit in one Claude Managed Agents (beta) session, and neither will ten memory stores, though a frontend repository and a backend repository can both be attached. The reason lies in the per-session caps on resources, the items attached to a session: 999 for files and 8 for `memory_store`, with multiple GitHub repositories supported.